**Q: Odd inconsistency: with no credential, my curl call to the Claude API gets a 401, but my Python SDK script never gets any HTTP status. Bug?**

That is expected behavior. The Claude API looks for a credential in the `x-api-key` or `Authorization` header and answers 401 `authentication_error` when it is missing, which is what curl saw. The Python and TypeScript SDKs fail before sending the request when they have no credential, so there is no 401 for your script to catch. A 401 also comes back when an API key is sent but has an invalid format, or has been revoked or deleted. Don't rely on a 401 handler to detect a missing credential in Python or TypeScript SDK code.